**Telling the customer from the agent in a Cobrowse session**

Two kinds of participant take part in a Zoom Cobrowse session: the user who shares a browser and the support staff who view the session. The first is the Customer, identified by the value 1, and the second is the Agent, identified by the value 2. According to the Zoom plugin's Cobrowse SDK authorization reference, that number goes in the JWT payload claim named `role_type`.